`sec-default` is a mod (a plugin whose behaviour lives in a hooks module) that ships inside Claude Code as the security default for organizations. It takes four options from an administrator: `allowManagedModsOnly`, `forceHotReloadPrompt`, `allowModsToOverrideDenyRules` and `allowModsToWriteUserSettings`. Each one goes in managed settings, inside the `options` object of the plugin's own `pluginConfigs` entry, which is keyed by `cc-plugin-sec-default@builtin`:

```json
{
  "pluginConfigs": {
    "cc-plugin-sec-default@builtin": {
      "options": { "allowManagedModsOnly": true }
    }
  }
}
```